Someone running a RainFocus-powered event may want to handle attendees, sessions, exhibitors, and meetings from within Claude. The Claude marketplace on claude.com lists a connector for that purpose, under the name RainFocus. Its tagline covers those four areas and ends with the words "all from Claude." The connector works by giving Claude access to the user's RainFocus event data.